Four file types are named as ones whose content Claude can read and analyze from a connected Drive: Google Docs, Google Sheets, Google Slides and PDFs. Claude can also send files the other way, uploading them straight into the user's Drive. These abilities are described in the Claude marketplace listing called Google Drive, which connects a user's Drive to Claude.